The event stream of a Claude Managed Agents session is reached with this request, where `{id}` identifies the session:

```
GET /v1/sessions/{id}/events/stream
```

Events arrive in real time in the Server-Sent Events (SSE) format. Expect the connection to be long-lived rather than a quick request and response. To keep it alive, the server sends heartbeats periodically, so bytes that arrive on the connection are not always session events.